NVIDIA OpenShell is a runtime option for self-hosted sandboxes in Claude Managed Agents, announced in public beta on Sep 28, 2026. Isolated sandboxes were not new at that point, since agents built with Claude Managed Agents already worked in them. What Anthropic's Claude changelog says OpenShell offers, when it serves as the runtime for a self-hosted sandbox, is a way for a team to limit what an agent can do and to review what it did.